**Q: We're rolling out Claude Tag in Slack. Which seats let people message Claude one-to-one, and does everybody need one just to use it in channels?**

One-to-one DMs have a seat requirement, and channels don't. To DM Claude, a person needs one of these:

* A seat that includes Claude Code.
* On the Enterprise plan, Cowork access on a **Standard** seat or a usage-based **Chat** seat.

The second route applies to the Enterprise plan only. Mentioning `@Claude` in a real Slack channel doesn't depend on seat type, so people whose seats don't qualify for DMs can still work with Claude there. The difference comes from how DMs run: on the person's own Claude account rather than the organization's agent.